A ski resort's lift-maintenance agent stalled because a dead process had left a folder where its notes needed to go. The developer removed the folder, waited, and saw the session still sitting `idle`. His next idea is to start a new session and paste the technician's request in again.

The existing session can be revived. In Claude Managed Agents (beta), a self-hosted worker that cannot mount a memory store fails the work item, the queued unit of work for that session. Recovery has two steps, in this order:

1. Fix whatever blocked the mount on the worker host.
2. Send the session a `user.interrupt` event.

That event puts the session's work back in the queue, and whichever worker claims it next tries the mount again. He has already finished the first step, so `user.interrupt` is what remains.